A developer maintaining firmware tooling for smart thermostats already retries failed Claude Opus 5.5 patches. He is unsure where the first attempt should start, and the cheapest setting feels risky.

Anthropic measured this escalation pattern, in which only failures get re-run, using Claude Platform's effort setting on its SWE-bench Pro coding subset:

| Claude Opus 5.5 policy | Solved | Cost (USD) |
| --- | --- | --- |
| `low`, then `high` on failures | 96.4% to 97.5% | about $0.17 |
| `medium`, then `high` on failures | 96.0% to 97.1% | about $0.24 |
| `high`, re-run on its own failures | 96.9% | $0.31 |

Starting at `medium`, the default for Claude Opus 5.5, or at `high` cost more than starting at `low`, and the solve rates were close. He should try `low` for the first attempt and `high` for the retry, then check the outcome on his own patches.